**ESLint hook won't start on Windows**

*My Claude Code plugin hook points `command` at the eslint entry in `node_modules/.bin` and passes flags through `args`. On Windows it won't launch. Why?*

Setting `args` puts the hook in exec form, where no shell is involved. On Windows, that form needs `command` to resolve to a real executable such as a `.exe`. The `.cmd` and `.bat` shims that npm, npx, eslint, and other tools install in `node_modules/.bin` aren't executables and can't be spawned without a shell.

One fix is to run the underlying script with `node`, which works on every platform because `node.exe` is a real binary:

```json
{
  "type": "command",
  "command": "node",
  "args": ["${CLAUDE_PLUGIN_ROOT}/node_modules/eslint/bin/eslint.js"]
}
```

The other is to drop `args` and use shell form, which can run the shim by name.